**Why the returned scope reads `workspace:inference`**

Comparing the granted scope with the requested one gives a mismatch on every customer billing connection in the Claude Platform OAuth beta. After a request for `billing:attribution`, the token response's `scope` field holds `workspace:inference`, on a code exchange and on a refresh alike. Both grants also deliver a `Bearer` token in `access_token`, labeled by `token_type`, with a lifetime of at most `3600` seconds in `expires_in`. The refresh token's remaining seconds appear in `refresh_token_expires_in`, a field that is left out if the response has no `refresh_token`.